Pagination, returning a list in portions, is covered by the mcp-builder skill's best practices reference in Anthropic's anthropics/skills repository. MCP tools that list resources should always respect the `limit` parameter, use `offset` or cursor-based pagination, and return `has_more`, `next_offset`/`next_cursor` and `total_count`. They should never load all results into memory, which matters especially for large datasets. A default of 20-50 items is typical. The reference's example response is this:

```json
{
  "total": 150,
  "count": 20,
  "offset": 0,
  "items": [...],
  "has_more": true,
  "next_offset": 20
}
```